**Spawning teammates without a setup step**

Starting a teammate in Claude Code needs no team setup as of version 2.1.178. With `CLAUDE_CODE_EXPERIMENTAL_AGENT_TEAMS=1` set, each session comes with a single implicit team, and the `name` parameter of the Agent tool is what spawns a teammate. Passing `team_name` to that tool remains valid, though the value has no effect. Along with this change to agent teams, the release dropped two tools, `TeamCreate` and `TeamDelete`.